# Reading the Zoom plugin's granular scope tables

The Zoom plugin, kept under `partner-built/zoom-plugin` in Anthropic's knowledge-work-plugins GitHub repository, is a Claude plugin for planning, building and debugging Zoom integrations. Among its files is `skills/oauth/references/granular-scopes.md`, a reference that maps Zoom API endpoints to their granular OAuth scopes, the permission names attached to individual endpoints.

Many of its tables follow one layout, in which each endpoint has two scopes: a base scope and the same string with an `:admin` suffix. Getting an email, for example, is listed with `email:read:msg` and `email:read:msg:admin`. This pairing holds for the Zoom Events groups Tickets, Video On-Demand and Video On-Demand Registrations, and for the Zoom Mail groups Drafts, History, Labels, Mailbox, Messages, Messages.Attachments and Settings.

The first segment of a scope shows the product. Zoom Mail scopes begin with `email:`, while the Zoom Events ticket and Video On-Demand scopes begin with `zoom_events:`.

The Tickets group illustrates the Events side. Five endpoints share four base scopes, because creating and updating use the same one:

| Endpoint | Base scope |
|---|---|
| Create tickets | `zoom_events:write:ticket` |
| Update ticket | `zoom_events:write:ticket` |
| Get a ticket | `zoom_events:read:ticket` |
| List tickets | `zoom_events:read:list_tickets` |
| Delete a ticket | `zoom_events:delete:ticket` |

On the Mail side, three groups contain a single read endpoint each. History lists the history of events for a mailbox under `email:read:history`. Mailbox returns the mailbox profile under `email:read:profile`. Messages.Attachments fetches a specified attachment of an email under `email:read:attachment`. All of these ticket and mail scopes also appear with their `:admin` forms.